**`bedrock.WithLoadDefaultConfig` in the Go SDK**

`bedrock.WithLoadDefaultConfig(context.Background())` is the option that, passed to `anthropic.NewClient`, produces a Go client for Claude on Amazon Bedrock (`bedrock-runtime`). It comes from `github.com/anthropics/anthropic-sdk-go/bedrock` and uses the default AWS credential provider chain. A `us.` model ID selects the US regional endpoint (CRIS). Models numbered 4.6 or lower, including Claude Opus 4.6, don't support API version `2026-10-21` on Bedrock, so pin an earlier SDK.

```go
import (
	"context"

	"github.com/anthropics/anthropic-sdk-go"
	"github.com/anthropics/anthropic-sdk-go/bedrock"
)
// ...
	client := anthropic.NewClient(
		bedrock.WithLoadDefaultConfig(context.Background()),
	)

	message, _ := client.Messages.New(context.Background(), anthropic.MessageNewParams{
		Model:     "us.anthropic.claude-opus-4-6-v1",
		MaxTokens: 256,
		Messages: []anthropic.MessageParam{
			anthropic.NewUserMessage(anthropic.NewTextBlock("Hello, world")),
		},
	})
```